# daemon_version_mismatch and daemon_unverified

`daemon_version_mismatch` and `daemon_unverified` are errors from the MCP Inspector's mcpdo tool (v2) about the running `mcpdod` daemon. The first means the daemon comes from another Inspector release and was refused. Stop it normally:

```bash
mcpdo daemon stop
```

The second means the daemon comes from a release that predates the `hello` challenge, in which the daemon proves it holds the command's token. `mcpdo daemon stop` cannot reach such a daemon, so end the process directly, using Task Manager on Windows or this command elsewhere:

```bash
pkill mcpdod
```